**Code review skipped — no new changes** is a title the **Claude Code Review** check run can show after you push to a GitHub pull request. It means Code Review, Claude's managed review service, kept the result of an earlier review and did not start another. It also means no Important finding (a bug that should be fixed before merging) from that review is still open, so you don't need a new review.